A solo advisor has her portfolio software connected but no live link to the firm that holds her clients' accounts. Can she still get titling and beneficiaries into her meeting document? The estate-and-tax-brief skill in Anthropic's Claude for Financial Advisors plugin covers this case, and also the case where the custodian is connected but doesn't report an account's beneficiaries. It tells Claude to take that account's titling and beneficiaries from the portfolio or alts (alternative investments) platform, from the estate platform's balance sheet, or from the advisor. Each value is attributed to whichever of them returned it. A value that stands in for the custodian is reported as that platform's own and never as the custodian's record. If Addepar returned the registration, the brief credits Addepar, not Schwab.